A reviewer on a museum's exhibit-planning tool left a comment on the pull request: the listing of Claude's document abilities returns only short labels, so where are the actual instructions, and is something broken?

Nothing is broken. The Skills API call `client.skills.list(source="anthropic")` in the Python SDK returns metadata for each Agent Skill, meaning its name and description. Claude loads that metadata at startup and uses it to determine which Skills are available.

The design is called progressive disclosure, and this is its first level: Claude discovers a Skill without loading the full instructions yet. The second level happens during a request. When the tool asks `claude-opus-5-6` for a presentation and lists `pptx` in `container.skills` with code execution enabled, Claude determines that the PowerPoint Skill is relevant and loads its complete instructions at that point.